**Sharing a Claude script with teammates without leaking my secret**

*I want to push a little Ruby experiment to our repo so others can run it on their laptops. Right now my key is a string on line 3. What should line 3 look like?*

Remove the string and construct the client with no arguments. With the Anthropic Ruby SDK, this is the preferred form for local development:

```ruby
require "anthropic"

client = Anthropic::Client.new
```

The client resolves credentials from the environment of whoever runs the script. It accepts the `ANTHROPIC_API_KEY` variable, or the `ANTHROPIC_AUTH_TOKEN` variable, or a profile created by signing in with the `ant auth login` command. Each teammate supplies one of those. Anyone using the sign-in should know that the gem, through at least version 2.22.0, reads it but never renews it; `ant models list` renews it.